**Q: I noticed the zero data retention status for the Messages API comes with a caveat about Covered Models. Does the HIPAA status have similar fine print?**

None is listed. For the Claude Messages API, the HIPAA data handling status reads "Eligible", meaning eligible for HIPAA readiness, and Anthropic gives no further details with it. The zero data retention (ZDR) status is the one with extra wording: it is eligible, restrictions apply to Covered Models, and it is described as covering standard API calls for generating Claude responses. So the Covered Models note appears with ZDR, while the HIPAA entry stands as "Eligible" alone. Both statuses apply to the `/v1/messages` endpoint.